Who a Claude Design project link actually admits can be narrower than its stored setting, because organization-level settings may restrict it further, and changing them produces no project event. The stored setting is "invited" (owner plus individually invited members only), "org" (anyone in the project's organization, if that organization's sharing settings permit org-wide visibility), or, for projects predating the link-sharing restriction, possibly a legacy "public". The Claude Compliance API feed, `GET /v1/compliance/activities`, reports this post-change value on `design_project_sharing_updated` activities in the `new_scope` field.